**Our app either cuts long chat histories too aggressively or not enough. What does the Claude API offer so I can stop guessing at sizes?**

Use token counting. It tells you how many tokens a message contains before that message goes to Claude, so you can trim against a measured number and fit the prompt to a target length. The endpoint is `messages/count_tokens`. The same pre-send number has two other uses: staying ahead of rate limits and costs, and making model routing decisions, meaning choosing which Claude model should handle a request. Treat the result as an estimate, because the input tokens actually used when the message is created can differ by a small amount.